Telemetry from Claude Desktop and Cowork that passes through a Claude apps gateway began including the identity provider (IdP) subject as of the Claude Code 2.1.274 release on September 17, 2026. Anyone looking for that subject in the telemetry from these two apps finds it under the name `enduser.sub`.